**I'm a postdoc and I already bounce ideas off Claude all day. What I'd love is for it to run an analysis on my data and look things up in scientific databases, rather than just talk about it. Is there something for that?**

Look at Claude Science, a beta feature that gives Claude research tools. Three kinds of tools it includes match your wish list closely: writing and running analysis code, searching scientific databases, and connecting to remote compute.

Claude Science lives at claude.ai/science and is rolling out on Pro, Max, Ultra, Team, and Enterprise plans. If your lab is on Team or Enterprise, ask an Owner or Primary Owner to enable it first, under Organization settings > Claude Science.